**Working with Claude as a thought partner**

Some people hand a task over to AI completely, while others think it through together with the AI. Anthropic calls the second style augmentative. In the Claude.ai conversations that Anthropic analyzed, this thought-partner style was the form AI fluency took most often, and such conversations contained over twice as many fluency behaviors as quick, back-and-forth chats did. The result comes from the AI Fluency Index, published in February 2026.